**`key each once` from `press` in a Claude Code mod test**

When `press` reports `key each once` in a test for a Claude Code mod, the mod's drawing holds more than one button with the key that the test passed. The duplicate can arise with no `key` prop written anywhere: buttons that have the same label and no `key` prop share that label as their key. Set a separate `key` on every button in the tree that the `ui.render` hook returns.